# Code review: a custom tool for the Python Claude Agent SDK

**Submitted change**

```python
def search_company_news(company, topic):
    return "some text"

allowed_tools = ["search_company_news"]
```

**Comment 1: declare it as a tool.** A custom tool in the Python Claude Agent SDK is an async function decorated with `@tool`. The decorator takes three arguments. The first is the name the model sees, the second is a description that tells the model when to use the tool, and the third is an input schema. A schema written as `{"company": str, "topic": str}` is converted to JSON Schema automatically.

**Comment 2: fix the signature and return value.** The function should accept a single `args` dict and return a dict with a `content` list rather than a bare string. This is the pattern used in Anthropic's agent-sdk-workshop guided demo:

```python
@tool(
    "search_company_news",
    "Search recent news coverage about...",
    {"company": str, "topic": str},
)
async def search_company_news(args: dict) -> dict:
    return {"content": [{"type": "text", "text": "..."}]}
```

Any logic can go in the body, such as a database read or an API call.

**Comment 3: bundle it.** Decorated functions are grouped into a server object by `create_sdk_mcp_server()`. That object, not the function, belongs in the `mcp_servers` option of `ClaudeAgentOptions`.

**Comment 4: use the full tool name.** Tools from a registered server follow the pattern `mcp__<server name>__<tool name>`, with double underscores. If the server is registered under the key `"research"`, the entry in `allowed_tools` should read:

```python
allowed_tools=["mcp__research__search_company_news"]
```

By the same rule, a sibling tool called `get_company_financials` becomes `mcp__research__get_company_financials`.